An alert that watches only `review-cases/` in an Amazon S3 Case bucket misses part of what Anthropic sends under Enterprise Frontier Safeguards (beta). Besides the Safety Cases themselves, which ask your team to investigate messages, Anthropic can write to you about those cases. To respond promptly, cover both file types with alerts. The second type is the Safety Notice; those that Anthropic writes as files are stored individually under `review-notices/`, where triage staff and reviewers read them.